The Chaser plugin for Claude, which connects to Chaser's task management and project tracking inside Slack, lists 11 tools on its Claude marketplace page. Every tool name begins with the prefix `tasks_`. In the order listed, they are:

```
tasks_acknowledge
tasks_complete
tasks_complete_for
tasks_complete_for_all
tasks_create
tasks_delete
tasks_info
tasks_list
tasks_log_time
tasks_reopen
tasks_update
```